Can a tool be added to an agent while a long session is still in progress? With Claude Managed Agents (beta) it can, and the running session carries on with the config it started with. The session fixed its version at creation. Adding the tool changes the agent, so the update creates a new version next to the earlier one, which stays as it was. The mechanism behind this is agent versioning: immutable versions, with sessions pinned at creation time.